**`client.Skills.Versions.New` in the Anthropic Go SDK**

`client.Skills.Versions.New` is the method in the Anthropic Go SDK (anthropic-sdk-go) that creates a new version of a skill. Its arguments are a `context.Context`, the skill's ID as a string, and an `anthropic.SkillVersionNewParams` value. The call is sent as POST /v1/skills/{skill_id}/versions, and it returns `(*anthropic.SkillVersion, error)`.

```go
// client is the SDK client, ctx is a context.Context,
// skillID is a string, params is an anthropic.SkillVersionNewParams
skillVersion, err := client.Skills.Versions.New(ctx, skillID, params)
```